Exotool, a plugin in the Claude plugin marketplace for building Progressive Web Apps (PWAs) from a description, divides the job between Claude and Exotool itself. Claude designs three things in the user's Exotool account: the screens, the logic and the stored data. Exotool then compiles those into two bodies of code, the device-side code and the server-side code.